**Failed MCP server connections in the TypeScript Agent SDK**

When a connection to an MCP server fails, an application built on the TypeScript Claude Agent SDK has a place in the server's status to look. That place was added on 2026-01-07 with release 0.2.0, specifically for connections that failed. It took the form of a field named `error` on `McpServerStatus`.